**Q: A colleague swears she's still working in a project, yet the Compliance API answers 404 for its ID. Is she looking at something stale?**

Not necessarily. When the Compliance API returns a 404 with type `not_found_error` for a project, the usual explanation is that the ID never existed or the project was deleted. There is an exception, though: the Compliance API doesn't return every project in the new projects experience. A project there can be alive and still produce the 404.

Treat the error as strong evidence of deletion rather than proof. Before recording the project as gone, compare the ID with recent `claude_project_created` and `claude_project_deleted` activities in the Activity Feed, which keeps a project's lifecycle events.